An open-source maintainer has written a package of workflow instructions for Claude. Some of his contributors use other AI tools, and they ask whether his work is locked to one vendor. He also admits that part of it leans on features of one platform.

Anthropic published Agent Skills as an open standard. A skill is a folder of instructions that teaches an AI a workflow, and in "The Complete Guide to Building Skills for Claude" Anthropic states its belief that, like MCP, skills should be portable across tools and platforms: "the same skill should work whether you're using Claude or other AI platforms."

Anthropic adds a qualification: some skills are designed to take full advantage of a specific platform's capabilities. Authors can note this in the skill's compatibility field, which is where the maintainer would record his platform dependence.